A lockup expiration, a management transition and the close date of an acquisition all fall under one heading when upcoming events are collected company by company. So do regulatory approvals for M&A deals, contract renewals or expirations, FDA approvals and regulatory decisions, and product launches or announcements. Lockup expirations appear as the example of insider trading windows. The heading is "Corporate Events", and it comes from `catalyst-calendar`, an equity-research skill in Anthropic's anthropics/financial-services repository.